**Why doesn't each AWS compute service need its own Claude API auth code?**

*Honest curiosity: Lambda functions, EC2 instances, ECS tasks, and EKS pods are very different environments. How can one federation setup work in all four?*

The common ground is ambient AWS credentials, meaning the credentials the workload already has in its environment. The AWS STS `GetWebIdentityToken` API uses those, so the same Workload Identity Federation integration with the Claude API covers Lambda, EC2, ECS, and EKS. In each case STS returns an OIDC token, signed by AWS, that asserts the caller's IAM identity, and the workload exchanges that token to authenticate to the Claude API. The workload does need an IAM role attached, with permission for `sts:GetWebIdentityToken`.